**Q: I looped over the result of `get_mcp_status()` expecting servers and got the string `mcpServers`. What does this method actually return?**

It returns a dict that wraps the list. In the Claude Agent SDK for Python, `ClaudeSDKClient.get_mcp_status()` gives you an `McpStatusResponse`, a `TypedDict` with one key, `mcpServers`. That key holds the list of `McpServerStatus` entries, each describing the status of an MCP (Model Context Protocol) server. Iterating over the dict itself yields its key, which explains the string you saw.

```python
class McpStatusResponse(TypedDict):
    mcpServers: list[McpServerStatus]


def print_servers(response: McpStatusResponse) -> None:
    for server in response["mcpServers"]:
        print(server["name"], server["status"])
```

The key is spelled in camelCase, `mcpServers`.